**Human analysts still look at the serious findings from eSentire's AI investigations, right?**

They do. At eSentire, senior analysts review and act on every critical finding produced by the Atlas platform's investigations, which run on Claude Opus 4.6. Anthropic's case study describes this review as a trust layer that automation alone doesn't provide. The AI analyzes every signal in depth, which frees the human team to focus on the judgment calls that the case study says matter most: customer engagement, containment decisions, and remediation strategy.